**I run the tenant in Claude for Government and want organizations to stop editing the plugin list. Possible?**

Yes. A tenant administrator can lock the plugin list. In the admin portal, go to **Settings > Config**, open the **Plugins** card, and apply the lock under **Advanced: raw configuration**. With the lock in place, the list is read-only for organizations.

This matters because plugins can normally be added at either the tenant or the organization level, and an organization's plugin takes priority over a tenant plugin of the same name for that organization's members.